**Returning to standard context to clear an entitlement error**

One way past Claude Code's `Usage credits required for 1M context` error is to stop requesting the 1M-token window. This fix applies when you chose a 1M variant explicitly. If switching doesn't help, some other configuration location may still hold a 1M model ID and needs checking. The switch itself is done by running `/model` and picking an entry whose name lacks the `[1m]` suffix.